On Windows, pressing Enter once canceled the prompt shown after sending a message with a folder, which left the message unsent. From 2027-01-05, the same key granted access to the folder on both Windows and macOS. The prompt is Claude Desktop's question about folder access, and the change shipped in v20.24353.0.